Custom slash commands in Claude Code are among the things that Anthropic's guide "Scaling agentic coding across your organization" asks pilot users, the first developers in a rollout, to create. The commands should be tailored to the organization's codebase and standards. The guide offers three examples:

```
/migrate-db
/add-feature
/fix-security
```

The first is for database schema updates, the second comes with company-specific boilerplate, and the third is for common vulnerability patches.